**Isn't the SQL tool in the Opsera DevSecOps plugin just an injection detector that flags problems and leaves the fixing to me?**

It does more than that on both counts. In the Opsera DevSecOps plugin from the Claude plugin marketplace, this command detects SQL injection risks and also exposure of PII (personally identifiable information):

```
/sql-security
```

The plugin's listing adds that the SQL security tool discovers privilege escalation risks as well. On the fixing side, the listing says that the tool offers AI-powered auto-fix suggestions, and it describes the capability elsewhere as "SQL injection detection with automated fixes."